**Q: Does the payroll-prep skill in Anthropic's Small Business plugin document the ways a payroll run can go wrong?**

Yes. The skill, in the GitHub repository anthropics/knowledge-work-plugins, includes a reference file titled "Gotchas" at `small-business/skills/payroll-prep/reference/gotchas.md`. It covers "the mistakes that shortchange a person or double-pay a period." The file draws a line between these mistakes and ordinary bookkeeping slips: "Payroll errors are not accounting errors — they land in someone's bank account on Friday." Each entry names a mistake, explains why it matters, and contrasts a bad approach with a good one. Topics include missing clock-outs, break deductions, employer taxes, changed pay rates, submitting the run and names with no hire record.